**Two retries after an unrecognized `400` or `422` in Claude Code**

After a `400` or `422` error it doesn't recognize, Claude Code can send the request up to two more times: first exactly as before, then with earlier turns' thinking blocks omitted. A direct connection to the Claude API is the exception, where these retries don't happen. To switch off both attempts on other connections, set the environment variable `CLAUDE_CODE_DISABLE_REPLAYED_THINKING_PROBE` to `1`, which needs Claude Code v2.1.334 or newer.

```json
{
  "env": {
    "CLAUDE_CODE_DISABLE_REPLAYED_THINKING_PROBE": "1"
  }
}
```